# Questions and answers: Zoom Meeting SDK events on Windows

These answers follow the Windows Meeting SDK guide in the partner-built Zoom plugin in Anthropic's knowledge-work-plugins repository. They concern two C++ interfaces, `IAuthServiceEvent` for authentication and login events and `IMeetingServiceEvent` for meeting events.

**Where does the outcome of JWT token validation arrive?**
It arrives in `IAuthServiceEvent::onAuthenticationReturn(AuthResult ret)`. Per the guide, nothing else in that interface fires with JWT auth, since the remaining methods are for user login.

**How does an app learn why a user login failed?**
`onLoginReturnWithReason(LOGINSTATUS ret, IAccountInfo* pAccountInfo, LoginFailReason reason)` gives the login result along with a fail reason. It applies to user login, not JWT.

**Do the two "Expired" methods mean the same thing?**
They differ. `onZoomIdentityExpired()` says the Zoom identity has expired, so the token needs regenerating. `onZoomAuthIdentityExpired()` gives a 10-minute warning that the Zoom auth identity is expiring soon.

**Which `IMeetingServiceEvent` methods relate to network trouble?**
`onMeetingStatisticsWarningNotification(StatisticsWarningType type)` raises statistics warnings such as network issues. `onUserNetworkStatusChanged(MeetingComponentType type, ConnectionQuality level, unsigned int userId, bool uplink)` reports a shift in a user's network quality.

**When do meeting parameters become available?**
`onMeetingParameterNotification(const MeetingParameter* meeting_param)` delivers them right before the meeting starts.

**What happens when a meeting is at capacity?**
`onMeetingFullToWatchLiveStream(const zchar_t* sLiveStreamUrl)` fires and provides a livestream URL.

**Which callbacks cover topic, AI Companion and suspension?**
A changed meeting topic triggers `onMeetingTopicChanged(const zchar_t* sTopic)`. A change in AI Companion status triggers `onAICompanionActiveChangeNotice(bool bActive)`. Suspension of participants' activities triggers `onSuspendParticipantsActivities()`.